`rivet-sdk`, a skill in the partner-built Zoom plugin for Claude (repository anthropics/knowledge-work-plugins), acts as background reference for Zoom Rivet, a JavaScript and TypeScript server framework for Zoom integrations. Its front matter marks it `user-invocable: false` and lists ten trigger phrases, each containing the word "rivet":

```yaml
user-invocable: false
triggers:
  - "rivet"
  - "zoom rivet"
  - "@zoom/rivet"
  - "rivet javascript"
  - "rivet sdk"
  - "rivet webhook"
  - "rivet oauth"
  - "rivet lambda"
  - "rivet team chat"
  - "rivet chatbot"
```